Sometimes a client no longer wants to execute a custom tool call that is allowed and that a workflow run's thread is still waiting on after an interrupt. In Claude Managed Agents (beta), the client cancels such a call by answering it with an error result instead of real output. For an inventory lookup tool, the explanation might read "Lookup not performed because the job was called off." That reason goes in the result's `content`, and the result is marked as an error by setting `is_error` to `true`.